**Which MCP results must say how long they stay fresh**

Five Model Context Protocol (MCP) methods return results that have to carry a freshness hint: the four listing calls `tools/list`, `prompts/list`, `resources/list` and `resources/templates/list`, plus `resources/read`. For each of them the server MUST include a number of milliseconds during which the client may rely on its cached copy. That number goes in the `ttlMs` field, as defined by SEP-2549 ("TTL for List Results", created 2026-04-09, status Final). Protocol changes made after the proposal was finalized appear in the current specification rather than in the SEP.